Four kinds of app serve as high-level scenarios for developers who build with the Zoom Video SDK in Flutter. One is a custom collaboration room on mobile, another handles telehealth or support sessions, a third runs a live class or cohort, and the last accompanies an event. The list appears in `skills/video-sdk/flutter/concepts/high-level-scenarios.md`, part of the Video SDK skill of the partner-built Zoom plugin for Claude in the `anthropics/knowledge-work-plugins` repository on GitHub.